**Reference: Tools in the Bird Plugin for Claude**

Bird, a communications plugin in the Claude marketplace, says its tools are generated from Bird's live API, the same surface on which Bird's own dashboard runs. Bird draws two conclusions from this: Claude can do through the plugin whatever the user's account can do, and the list a client displays is always the current one and grows as Bird grows. The names below are tools that Bird's listing shows, grouped by prefix.

**Audiences**
- `audiences_create`, `audiences_get`, `audiences_list`, `audiences_update`, `audiences_delete`
- `audiences_add_contacts`, `audiences_list_contacts`
- `audiences_remove_contact` (singular) and `audiences_remove_contacts` (plural), listed as two separate tools

**Contacts and contact properties**
- `contacts_create`, `contacts_batch`
- `contact_properties_create`, `contact_properties_get`, `contact_properties_list`, `contact_properties_update`
- `contact_properties_archive`, `contact_properties_unarchive`

**Compliance**
- `compliance_identities_list`
- `compliance_requirements`
- `compliance_submissions_create`
- `compliance_submissions_resupply`

**Billing**
- `billing_plans_get`
- `billing_plans_list`

**Keys**
- `api_keys_create`

The names generally follow one pattern, with the resource first and the action last, as in `billing_plans_list` or `audiences_update`; `compliance_requirements` names a resource alone. Because Bird generates the tools from its API and says the set grows over time, the list shown in your own client is the one to treat as current.